Suppose a request to the Claude API's `GET /v1/organizations/webhooks` carries the correct beta header, `anthropic-beta: webhooks-2026-10-07`, and still comes back with `404`. That status is what an organization receives while Anthropic has not yet switched the feature on for it, since access is granted one organization at a time. The feature in question is organization webhook endpoints, currently in beta, which covers endpoints owned by the organization rather than by one of its workspaces.